Before booking a setup call with the company's Gong admin, Lukas, an operations generalist at a startup, wants a checklist. Last time he connected a tool he had to reschedule because a value was missing. He needs to know exactly what Claude will ask for to reach Gong.

The connect form for the Gong connector in Claude Tag has three fields:

| Field | Value |
| :- | :- |
| Claude's access key | The access key from Gong |
| Claude's access key secret | The access key secret from Gong |
| Allowed websites | `api.gong.io` (preset) |

Lukas should collect the key and the secret, since both are required. He should also get the company's own API base URL, because Gong assigns one to each company, like `us-46459.api.gong.io`. That URL goes under **Allowed websites** on the form's **Advanced** tab.